**Q: We already have entries written for the Claude API's `fallbacks` parameter. Moving to the SDK middleware, do I rewrite them in a new format?**

A: No rewrite is needed. Entries in the list of the client-side refusal fallback middleware, a beta feature of the Claude SDKs, have the same shape as entries of the `fallbacks` request parameter, so the objects move over as they are.

The part to change is the request. After you copy the entries into the middleware's list, delete `fallbacks` from every request that the middleware handles. A request that still sets it makes the SDK raise an error, and that happens before anything is sent, so Claude never receives the call. During a migration, search your call sites for leftover `fallbacks` arguments.